**I'm new to the anthropic-cli repo and someone handed me a newer `viewer.html` for the web session viewer. How do I get it in there, and do the gzip options matter?**

Gzip the newer build over the existing file. In anthropics/anthropic-cli, the viewer that `ant beta:sessions connect --web` serves is `viewer.html.gz` in `internal/sessions/web/viewer/`, a prebuilt build of the Console session viewer that is stored gzipped and embedded into the `ant` binary as-is. From that directory, run the following, pointing the path at your new file:

```sh
gzip -9 -n -c path/to/viewer.html > viewer.html.gz
```

The options do matter: `gzip -9 -n` keeps the output reproducible. Afterward, the `session-viewer-build` meta tag in the file tells you which build is now vendored.